A student has cloned a ticketing demo to study its interface and has not yet set up any credentials. She wonders how much she can explore before doing so. In ACME Tickets, the entertainment demo in the anthropics/commerce-agents repository, the line falls at chat. Browsing the catalog works without an API key, and so do the merchant portal's widgets. Chatting with the agents does need one: `ANTHROPIC_API_KEY` must be set, either in the `.env` file at the root of the repository or in the environment. She can therefore start the demo with `python scripts/run_demo.py entertainment`, look through the shows on port 3003, and supply `ANTHROPIC_API_KEY` in one of those two places once she wants to ask the storefront agent a question.